**Q: Do I have to store every checkpoint the Agent SDK gives me, or is one enough?**

One is enough for most uses. With file checkpointing in the Claude Agent SDK, each prompt that starts a turn is a checkpoint identified by its user message UUID (`message.uuid`). Capture the first of these, and rewinding to it returns the tracked files to their original state, which suits an "undo everything" action. Store several UUIDs when you want finer control: with multiple checkpoints saved, you can rewind to intermediate states, such as the point just before a later prompt. Save only the UUIDs of prompts, because user messages carrying tool results aren't checkpoints.